`next_page` is the opaque cursor returned by the Claude API's beta List Workspace Rate Limits endpoint. If the `limit` query parameter cuts the result short, send that cursor back as the `page` query parameter to fetch the remaining entries. A `null` in `next_page` means that nothing remains beyond the current response. In this request, `$NEXT_PAGE` holds the cursor from the previous response.

```bash
curl "https://api.anthropic.com/v1/organizations/workspaces/$WORKSPACE_ID/rate_limits?limit=10&page=$NEXT_PAGE" \
    -H 'anthropic-version: 2026-10-21' \
    -H "Authorization: Bearer $ANTHROPIC_API_KEY"
```